**Human review of Claude Science content at Anthropic**

Human review of Claude Science model-call logs (Anthropic's records of requests to Claude), published skills, or Compliance API transcripts requires a specific reason. Examples include examining content that automated safety systems flagged, responding to a security incident, or meeting a legal obligation. Access runs through a controlled path, is logged as the Data Processing Addendum describes, and is limited to personnel whose role requires it. Content reviewed this way isn't used to train Claude models. Feedback a member chooses to send is handled separately. The Claude Science desktop app closed on December 16, 2026 (January 8, 2027 for Enterprise).